**We run self-hosted Claude Managed Agents on Amazon EKS with gVisor sessions in progress. Switching to `runc` just adds a second class, so I can upgrade any time, yes?**

Hold off, because the switch takes something away. On an existing Amazon EKS install, the Helm upgrade that moves sandboxes to `runc`, the standard container runtime, removes the `gvisor` RuntimeClass. The command in question is this one, run once `cma-values.yaml` names the `runc` class:

```bash
helm upgrade cma kubernetes/chart --namespace cma -f cma-values.yaml --wait
```

Wait until you are finished with the sessions that use the `gvisor` class, and run the upgrade after that.